**Q: I'm adding a second Google Cloud identity to a Claude Tag bundle. It uses a different service account, yet the dialog says an existing connection "already covers" the host and won't connect. Why does that matter?**

Claude Tag uses the first connection in a bundle whose hosts match a request, so the new identity would never be used for the shared host. The **Connect a Google Cloud identity** dialog therefore refuses when another Google Cloud connection in that bundle already has the host under **Allowed hosts**, whatever its provider or service account. You have three fixes:

- Remove the shared host from the new connection's **Allowed Google hosts**.
- Choose another bundle.
- To give the host to the new connection, first narrow the existing connection's **Allowed hosts** in its **Edit connection** dialog.